Rewriting old messages, filtering thinking out of the history, and routing turns across accounts are three habits to look for before adopting Claude Opus 5.6. Messages API code from Claude Sonnet 5 or 5.5, or from Claude Opus 4.1, 4.5, 4.6, 4.7, 4.8, 5, or 5.5, must preserve past turns as they were and return all thinking blocks. With multiple accounts, code from those Opus models or Claude Sonnet 5 must also hold a conversation to the account where it began, or to a linked account.